**Claude Tag: An Overview**

Claude Tag is Anthropic's product for bringing Claude into Slack. People call on it by typing @Claude, the same handle that appears at the top of its product page. Once tagged, it reads the thread, understands the full context and reacts in real time. Claude Tag is available to Claude Enterprise and Team customers in Slack.

The basic interaction is a mention. Someone writes @Claude in a thread or channel, and Claude picks up the context that the participants already share. Length and disorder are not obstacles: Anthropic says Claude can be tagged into any thread, "no matter how long or messy," and that it reacts to the context, the decisions and the open questions it finds there. The requests Anthropic gives as examples are running the numbers, filing a ticket and turning a chaotic chat into a list of action items.

The person who typed the mention is not the only audience. Anthropic describes Claude Tag as a shared resource in the channel. Claude brings forward what matters to the channel as a whole rather than only to the requester, and because the work is visible to everyone, any teammate can build on it.

Slack is the platform available today. Anthropic's product page lists Microsoft Teams as coming soon, and describes a similar pattern for it: users will tag @Claude in Teams, where it will read the conversation, understand the context and respond in real time.